# Review notes: a government agency's Specialized Access checklist

A government agency holds Specialized Access in Anthropic's Cyber Verification Program. Its draft checklist makes four claims about the program's security requirements, and a reviewer comments on each.

**Claim 1: "We have a FISMA Authority to Operate, so the Government Entities provision applies."**
More evidence is needed. The authorization qualifies only together with an annual independent Inspector General assessment against NIST SP 800-53. Without that assessment, or an equivalent national scheme, the provision does not apply.

**Claim 2: "Once we qualify, we are exempt from the Specialized Access requirements."**
This is wrong. Qualifying satisfies three requirements: Managed Devices and Malware Protection, Background Checks, and Incident Procedure. The agency must still meet the rest, including Multi-Factor Authentication, Credential Management, Single Sign-On and Organization Accounts, Approved Users, Gateways, Customer-Operated Credential Systems, Revocation, Offboarding, and Network Egress.

**Claim 3: "Our authorization lets us keep static API keys for the Anthropic API."**
It does not. Credential Management is outside the three satisfied requirements. On Anthropic's first-party API and Console, static or long-lived API keys are not permitted, and all Approved Users and workloads must authenticate with short-lived credentials from the platform's native identity service.

**Claim 4: "If we don't qualify, a procedure for revoking credentials is enough."**
Revocation is one of three required subjects. An agency outside the provision must maintain a documented procedure for suspected compromise or misuse of the grant, and that procedure must address credential revocation, seat suspension, and notifying Anthropic. An agency inside the provision still needs the ability to revoke a compromised credential or identity within 24 hours, because Revocation is a separate requirement.